**The Slack channel I'm switching my Claude Tag resource to was already configured by a teammate in claude.ai. Does Terraform leave those settings alone?**

No. Changing `slack` replaces the `anthropic_beta_claude_tag_slack_channel` resource, and when the new channel is already set up, the apply clears settings as any first apply does. Each of `enabled`, `instructions`, `model`, `environment_id`, and `guest_policy` that you leave out of `settings` is cleared and then inherited, and the stored value can't be recovered. `reply_mode` keeps its value when omitted.

The plan warns about clearing but doesn't list the stored values, and `ignore_changes` has no effect on a first apply. Declare any values of your teammate's that you want to keep. The Claude Tag API is in beta and limited to Claude Enterprise organizations.